Image tiers set the size above which an input image is downscaled. Claude Haiku 5.5 is on the high-resolution tier, with thresholds of 2,576 pixels on the long edge or 4,784 visual tokens. Claude Haiku 4.5 and earlier Haiku models are on the standard tier, which downscales above 1,568 pixels on the long edge or 1,568 visual tokens. Large images can therefore cost more on Claude Haiku 5.5. At 2,000 by 1,500 pixels, an image takes about 2.5 times the visual tokens it takes on Claude Haiku 4.5.